**Disabling parallel tool use and disabling tool calls in the Python SDK**

Disabling parallel tool use and disabling tool calls were two separate additions to the Anthropic Python SDK. Support for turning off parallel tool use came in version 0.35.0 on 2024-10-04. Support for turning off tool calls came almost five months later, in version 0.49.0 on 2025-02-28.